The IT team at a logistics firm ships a small checker program, `C:\Tools\guard.exe`, that should vet Claude Code's tool calls on Windows machines. Its hook is written as `"command": "\"C:\\Tools\\guard.exe\""`, and developers see `PowerShell started no program`, because PowerShell prints a command made only of quoted strings.

For one `.exe` at a path without `$`, the fix is exec form, in which Claude Code starts the program with no shell. Remove the inner quotes, put the program in `command`, and put its arguments in `args`. A program that takes no arguments gets `"args": []`.

```json
{
  "type": "command",
  "command": "C:\\Tools\\guard.exe",
  "args": [],
  "onFailure": "block"
}
```

The `"onFailure": "block"` line, which requires Claude Code v2.1.295 or later, matters here. Without it, the call can go ahead when the program fails, is missing, or times out. This fix doesn't apply to `.cmd` or `.bat` files.